**Pull request description: keep our Google Cloud federation settings for the Claude API in the repository**

*Purpose.* Our Compute Engine worker reaches the Claude API through Workload Identity Federation (WIF), in which Anthropic validates a Google-signed identity token and returns a short-lived access token. This change records the issuer and rule as JSON to send to Anthropic's Admin API. The Claude Console wizard takes identical values: open `platform.claude.com/keys/workload-identity`, click **Connect workload**, select the **Google Cloud** tile, and follow it through issuer, service account and rule.

*Issuer.* A federation issuer names the party that signs tokens. Discovery mode fits because Google's OpenID Connect (OIDC) discovery document is public.

```json
{
  "name": "gcp",
  "issuer_url": "https://accounts.google.com",
  "jwks": { "type": "discovery" }
}
```

*Rule.* A federation rule maps matching tokens to an Anthropic service account.

```json
{
  "name": "gcp-inference-worker",
  "issuer_id": "fdis_...",
  "match": {
    "audience": "https://api.anthropic.com",
    "claims": {
      "sub": "104892101234567890123",
      "email": "inference-worker@my-project.iam.gserviceaccount.com"
    }
  },
  "target": {
    "type": "service_account",
    "service_account_id": "svac_..."
  },
  "workspace_id": "wrkspc_...",
  "oauth_scope": "workspace:developer",
  "token_lifetime_seconds": 600
}
```

*Notes for reviewers.* Three placeholders need real IDs: `fdis_...` for the issuer, `svac_...` for the Anthropic service account and `wrkspc_...` for the workspace. The scope `workspace:developer` and the lifetime of 600 seconds follow Anthropic's example rule. The `sub` value is the Google service account's numeric unique ID, written as a quoted JSON string. Please confirm it against the output of this command:

```bash
gcloud iam service-accounts describe inference-worker@my-project.iam.gserviceaccount.com --format='value(uniqueId)'
```